Dana manages a physiotherapy clinic's front desk, and the staff handbook lives in ClickUp. The page on opening hours is out of date, and a new page about holiday cover has to be written. She asks whether Claude can help with written material as well as to-do items.

The ClickUp plugin for Claude covers documents alongside tasks. Its listing in the Claude marketplace names three document tools, a tool being a named operation that the plugin provides: readDocument, updateDocumentPage and createDocumentOrPage. Checking what the handbook currently says corresponds to readDocument. Correcting the opening hours corresponds to updateDocumentPage, which updates a page of a document. The holiday cover page corresponds to createDocumentOrPage, whose name covers creating either a document or a page. Dana would make these requests as natural language commands.